# How to resolve "unexpected `tool_use_id` found in `tool_result` blocks"

This 400 error from the Claude Messages API concerns async tools, where a call that is first answered with `status: "running"` can receive further results, called late results. The error means that a result isn't its call's first result, and that no async call in `messages` has its `tool_use_id`.

1. Copy the `tool_use_id` from the rejected result.
2. Search the request's `messages` for a `tool_use` block whose `id` equals it.
3. If the block is there, look at the call's first result. It was final, so the call was never async. A result without `status` is final, even when its `content` reads something like "job started". Drop the late result. For future calls that need several results, make the first answer a running result.
4. If the block isn't there, check the ID for a mistake and correct it if it's wrong.
5. If the ID is right and a message thread contains the call, open the first message of the continue request and place the late result ahead of any text.
6. If the messages that contained the call are simply gone, restore them from your own copy. The restored messages must include both the call and its results. Trimming the history and dropping the messages before a `compaction` block are two ways such messages disappear.
7. If no copy exists, drop every result of that call.

The API returns this error before it calls Claude.